Sofia leads a small web team and keeps three VS Code windows open. Each time she starts a Claude session, she connects it for remote use by hand, and she regularly forgets one.

The Claude Code VS Code extension can make the connection automatic. Sofia types `/` in the prompt box to open the command menu and selects **Enable Remote Control for all sessions**, which connects sessions to Remote Control automatically. The change also applies to sessions that are already open in VS Code, so she doesn't have to start new ones.

The entry requires extension v2.1.203 or later. Covering the sessions in her other VS Code windows requires v2.1.261 or later, which matters for her three-window setup. Turning the entry off works on open sessions too: it disconnects them.